**Design note: tokens, search charges and request flow for web search in the Messages API**

**Context.** We plan a feature in which Claude uses the Messages API web search tool to look up facts while it works on a request. We expect the requests to be search-heavy, so this note records how we handle cost and control flow.

**Two cost components.** We pay for tokens, and each search is billed on top of that. An estimate that counts only tokens leaves out the search charges, so ours must include both.

**Reducing tokens.** Dynamic filtering addresses the token side. Claude runs code over the search results and filters them, so that only relevant content enters the context window. That lowers token use on search-heavy requests like ours.

**Decision on model and version.** Dynamic filtering is on by default when two things hold: the model is Claude 4.6 or later, and the tool version is `web_search_20260209` or later. We will meet both conditions, and our entry in the `tools` list needs no additional field for filtering:

```json
{
  "type": "web_search_20260209",
  "name": "web_search"
}
```

If someone later changes the model or the `type` value, they should recheck both conditions.

**Request flow.** The common path is a single round trip. Claude usually completes all its searching during one request, and our code receives the finished answer. We can't assume this always happens, because the API can pause a long-running turn and return a `stop_reason` of `pause_turn`. Our code checks `stop_reason` on every response before treating the answer as complete.